**Q: On our multi-instance deployment of the Chat SDK × Managed Agents quickstart, the activity feed sometimes stays empty while the brief still arrives. I suspect it's harmless. Am I right?**

A: You are, the effect is cosmetic and the chat itself is unaffected. The activity feed is the live view of the agent's tool calls, and its fan-out in `src/activity.ts` is in-process. If the host routes `/api/activity` to a different instance than the one handling that turn's `/api/chat` request, the feed shows empty for that turn. The replies travel on the `/api/chat` response, which is why the brief still arrives.